Why can't one run both unprotect and remove an `anthropic_workspace`? The Anthropic Terraform provider decides whether a resource is guarded from what state records, and state still shows the guard as on until an apply has turned it off. Retiring or replacing a protected resource therefore follows an order: an earlier apply switches off `deletion_protection`, and a later one performs the destroy or replacement.